**Reading an organization's rate limits from TypeScript**

A developer who wants to see the rate limits for a whole organization needs the endpoint GET /v1/organizations/rate_limits. The Anthropic TypeScript SDK wraps that request in one method, which hands back an `OrganizationRateLimitsPageCursor`. That method is `list` on `client.organization.rateLimits`, and it is the sole method the resource provides.

```ts
// GET /v1/organizations/rate_limits
client.organization.rateLimits.list({ ...params })
```